**Workload Identity Federation or an API key: which should each of my agent workloads use?**

We have several Claude workspaces and workloads we trust to different degrees.

**Answer:** Prefer a Workload Identity Federation rule that is enabled in a single workspace only. Where federation isn't possible, use an API key scoped to that one workspace.

Either way, the aim in Claude Managed Agents (beta) is one workload, one workspace. A workload with access to several workspaces can act in any of them, so a ticket-reading support agent with broad access could operate where your internal automation lives. Put workloads with different trust levels in separate workspaces and confine each to its own. A session budget is no substitute, since it caps spending without limiting actions before the cap.